Lena, a cloud operations engineer, works at a company that reaches Claude through AWS. She has AWS credentials in her shell and needs her organization's spend since September 1, 2026. The snippet a friend sent her targets `api.anthropic.com` with a bearer key.

On Claude Platform on AWS, the beta Get Cost By Dimension endpoint has a regional host and is authenticated with SigV4 request signing:

```bash
curl -G https://aws-external-anthropic.$AWS_REGION.api.aws/v1/organizations/analytics/cost \
    -H 'anthropic-version: 2026-10-21' \
    -H 'anthropic-beta: analytics-usage-cost-2026-08-24' \
    --aws-sigv4 "aws:amz:$AWS_REGION:aws-external-anthropic" \
    --user "$AWS_ACCESS_KEY_ID:$AWS_SECRET_ACCESS_KEY" \
    -H "x-amz-security-token: $AWS_SESSION_TOKEN" \
    -H "anthropic-workspace-id: $ANTHROPIC_AWS_WORKSPACE_ID" \
    -d 'starting_at=2026-09-01T00:00:00Z'
```

The region appears in both the hostname and the `--aws-sigv4` value. The access key ID and secret go in `--user`, the session token in `x-amz-security-token`, and the workspace ID in `anthropic-workspace-id`. With no `group_by[]` or `time_bucket_width`, Lena gets one row for the whole range. The endpoint is not available to organizations with HIPAA readiness enabled.